Your own bucket is a requirement of Enterprise Frontier Safeguards, the beta feature, on Claude Models on Google Cloud (Anthropic managed). Use a new Google Cloud Storage bucket for this organization alone. If the organization already has a bucket, you can use that one instead. To add it, open the Data retention page in the Claude Console at platform.claude.com/data-controls/retention and select **Organization** at the top of the page.